For model selection, Claude Models on Google Cloud (Anthropic managed) adds no naming scheme of its own. The Anthropic-operated service behind a Google Cloud project takes the same model IDs as the Claude API. Two examples:

```
claude-opus-5-6
claude-sonnet-5-6
```

Nothing goes in front of the ID, and there is no `@` date separator in it. An ID already used against the Claude API is written identically here.